**Users of my homework-help app see a spinner while Claude works through a math problem. Can I show them something useful during that wait?**

You can show Claude's thinking, the work that Claude does before it answers. With thinking on the Claude API, an application can stream the response, display the thinking summary as it arrives, and display the answer after it. Students then follow the reasoning while the response is still being generated. Anthropic's example "Streaming thinking summaries" covers this pattern.

Don't set `display` to `"omitted"` here, because the API then sends no thinking text ahead of the streamed answer. Also plan for turns with nothing to show: with adaptive thinking, Claude determines for each request whether to think.